**Smallest working `ant` command to say hello to Claude from bash?**

Assuming the `ant` CLI is installed and authenticated (for example with `ant auth login`), this sends a request to the Messages API:

```bash
ant messages create \
  --model claude-opus-5-6 \
  --max-tokens 1024 \
  --message '{role: user, content: "Hello, Claude"}'
```

Three flags carry the request. `--model` selects `claude-opus-5-6`, `--max-tokens` is set to 1024, and `--message` holds one message with a `role` of `user` and the text in `content`. Watch the details when typing it: the flag is the singular `--message`, and its value is wrapped in single quotes with double quotes around the text.